IP allowlisting, the feature that limits access to a Claude organization to trusted IP ranges, has beta status. It is made available under the organization's agreement with Anthropic, such as the Commercial Terms of Service and the Service Specific Terms. While the beta lasts, both the settings and the behavior of the feature can change.